**Bird: Communications Infrastructure for Claude**

Bird is a plugin in the Claude marketplace that connects Claude to messaging and calling channels. With it, Claude can send email, SMS and WhatsApp messages, place calls, verify users and run an agent's inbox. Bird's listing sums up the product as "the communications infrastructure AI agents operate."

The case Bird makes for such a plugin rests on one observation: sooner or later, every AI agent has to reach a human. Bird names five typical occasions, which are verifying a sign-up, confirming an order, chasing an invoice, answering an inbox and placing a call.

Each channel, according to Bird, runs on Bird's own systems. Email, SMS and WhatsApp go out over Bird's sending infrastructure and carrier connections. Calls are placed on Bird SIP trunks, the trunks that carry voice calls on Bird's side. Live events reach every open browser and app over a service called Bird Realtime. Bird says the outcome is reported rather than assumed: Claude gets back a delivery timestamp or the exact failure reason instead of a guess.

Bird also distinguishes sending through an endpoint, such as an email address, from owning one. By Bird's account, Claude can do both. In a single call it can claim a durable email address for its agent, and it can then answer the mail that arrives at that address.